**Q: From what I understand, when my Claude model asks a smarter model for help through the advisor feature, I don't have to make a second API call myself. Is that so?**

That's correct. The Claude API's advisor tool (beta) works server-side inside a single request, with no extra round trips on your side. It pairs two models. The executor runs the agent loop, and the advisor is a higher-intelligence model that the executor can consult mid-generation for strategic guidance. When the executor hits something that needs deeper reasoning, it calls the advisor, receives a plan or course correction, and continues. Anthropic's May 13, 2026 computer use example pairs Claude Sonnet 4.6 as executor with Claude Opus 4.7 as advisor.